A note-taking app's Claude account login is waiting on Anthropic's approval. Meanwhile, the developer wants to delete one return address and add another. An existing address points to an authentication vendor's domain, which the team can't prove.

Sign in with Claude, a Beta Service, has specific rules for redirect URIs (the addresses that the browser returns to after sign-in) during a review. Any redirect URI change, even a removal, needs the homepage on a proven domain, one verified with a DNS TXT record. Each new URI must be on a proven domain as well, unless it is local: `localhost`, `127.0.0.1`, or `[::1]`.

Registered URIs need no proof, so the vendor's address can stay. Before editing the OAuth app in the Claude Console, the developer confirms that the homepage's domain is proven and that the new address is local or on a proven domain.